Before signing, enterprise buyers will ask a startup for controls, audit logging, and access management, according to Anthropic's Founder's Playbook. A founder has to design those and also decide which security and compliance fixes come first. The playbook's advice for the Launch stage is to take the findings from a Claude Code security and compliance scan of the codebase and hand them to Claude for help with both jobs.